Over 100,000 businesses trust the service, by the account given in one Claude marketplace plugin listing. The service in question helps small businesses and accounting firms in the United States pay bills, get paid, and manage their cash flow. That listing belongs to Melio, which identifies itself there as a Xero company and offers a plugin that connects a Melio account to Claude.